An operations analyst receives trade notices as screenshots. He already gets paragraph-style descriptions of them from Claude through LlamaIndex, then digs the numbers out with fragile string matching that breaks whenever the wording shifts.

LlamaIndex's multi-modal Pydantic program fits better, because it generates structured output from an image: the answer is parsed into a Pydantic class, a Python model with typed fields. The Claude Cookbook "Multi-modal" notebook, published March 8, 2024, imports it alongside the image-capable LLM class:

```python
from llama_index.core.program import MultiModalLLMCompletionProgram
from llama_index.multi_modal_llms.anthropic import AnthropicMultiModal
```

The notebook builds the program with `MultiModalLLMCompletionProgram.from_defaults`, passing the Pydantic class as `output_cls`, the loaded images as `image_documents`, the instruction as `prompt_template_str` and an `AnthropicMultiModal(max_tokens=300)` instance as `multi_modal_llm`. Calling the program on an email screenshot returned a fund name and a typed list of ticker entries.